To manage the Claude Tag settings of a connected Slack workspace as code, an organization can use the public beta Anthropic Terraform provider (`source = "anthropics/anthropic"`). Workspaces qualify whether the organization connected them directly or through their Slack Enterprise Grid. The provider distinguishes two views of such a workspace: the settings stored on it, and, when `include_inherited` is used, the settings that apply in it. The resource that models this workspace is named `anthropic_beta_claude_tag_slack_workspace`.